**Q: Is there an Anthropic session on cutting what we spend on Claude through AWS? When is it?**

Yes. "Tokenomics on AWS: Control and optimize your Claude spend" is a technical webinar from Anthropic and AWS, scheduled for October 21, 2026, from 10:00 to 11:00 AM PT. Its subject is how to optimize the cost of Claude on AWS. During the hour, the two companies plan to walk through a pair of before-and-after cost comparisons, one about admin setup for Claude products on Amazon Bedrock and one for builders on the Claude API.